**An IdP connection missing from the sign-in page**

An identity provider connection can have single sign-on enabled and still not be listed on the sign-in page. People can continue to use it in that case by beginning the sign-in from the identity provider's side. The Compliance API reports this visibility for each connection in the `identity_providers` setting of GET `/v1/compliance/organizations/{organization_id}/settings`, through the field `shown_at_sign_in`. True means the page lists the connection while its single sign-on is on, and false means it does not.